# How to List Network Destinations for the Claude Code Command-Line Tool on Claude for Government

These steps apply to the standalone Claude Code command-line tool when it signs in through Claude for Government. They do not describe Code sessions inside Claude Desktop. The term "managed settings" means the settings that connect the tool to Claude for Government.

1. **Allow the gateway.** Find the Claude for Government gateway address in the managed settings and permit HTTPS to it on port 443. Claude Code uses this address for three things: sign-in, organization settings, and model inference.

2. **Cover the browser step.** Sign-in finishes in the user's browser. The browser has to reach the Claude for Government host, that host's sign-in service, and the agency's identity provider. Claude Desktop has the same browser requirement.

3. **Add connector addresses.** Check which connectors an administrator has applied to **Claude Code** on the **Connectors** card. The tool contacts each connector's address from the user's device, so every one of those addresses must be reachable from there.

4. **Add OAuth sign-in services.** For each of those connectors that uses OAuth, the device also reaches the connector's own sign-in service.

5. **Account for background traffic.** The managed settings switch off Claude Code's background connections before sign-in. Those connections are release notes, update checks, and the official plugin marketplace.

Repeat steps 3 and 4 when an administrator applies another connector to **Claude Code**, because the new connector brings its own address.